The internal dashboard of a data-analysis startup shows a blank in its workspace column on every line, and a few lines have no model name either. The developer suspects corrupted data.

Both blanks are expected in Claude Platform's Usage and Cost Analytics API (beta). Each row's `group` object holds every dimension, but a dimension stays `null` unless the request names it in `group_by[]`. The workspace column fills only after `workspace_id` is added there. `group_by[]` accepts up to five dimensions. Even a grouped dimension is `null` on rows that have no value for it, and `model` on code execution usage is one such case.

With the Python SDK:

```python
client = anthropic.Anthropic()

rows = client.beta.organization.analytics.usage.list(
    starting_at="2026-09-01T00:00:00Z",
    ending_at="2026-09-08T00:00:00Z",
    group_by=["model", "workspace_id"],
)
```